**Q: We already run OpenTelemetry. How do I register our endpoint for our organization through the Claude API, and how do I check which ones are set up for certain workspaces?**

In the beta Claude API these are called telemetry destinations, and both operations share one path:

```
POST /v1/organizations/telemetry_destinations
GET  /v1/organizations/telemetry_destinations
```

The `POST` call, Create a Telemetry Destination, registers an OpenTelemetry destination for the organization. The `GET` call, List Telemetry Destinations, returns the organization's destinations with the newest first. The list can optionally be narrowed to only those destinations that cover given workspaces, which answers your second question.